A platform engineer runs an AI code reviewer on her company's own model account. Leadership wants it extended from one department to all of them, and she worries that the bill will grow at the same rate.

Greptile's results speak to this. After shifting to the Claude Agent SDK, Greptile achieved prompt cache hit rates close to 90%. Prompt caching reuses previously processed prompt content, and a hit is a successful reuse. According to Anthropic's case study, the gains were immediate, increased compute efficiency, and reduced costs for both Greptile and its self-hosting customers. Customers who self-host Greptile using their own Anthropic instances can therefore roll out AI code review at larger scale without proportional cost increases.